**`availableModels` with `availableModelsMatch: "exact"` in Claude Code**

`availableModels` and `availableModelsMatch` work together in Claude Code's `managed-settings.json` to fix the selectable models at named versions. The first key lists the model IDs, and the second makes each ID entry permit only the version it names. This configuration permits Opus 5 and Sonnet 5 and no later release of either:

```json
{
  "availableModels": ["claude-opus-5", "claude-sonnet-5"],
  "availableModelsMatch": "exact"
}
```

`availableModelsMatch` requires Claude Code v2.1.283 or later and is ignored, with a warning, outside managed settings.